A full research plan has to justify the choice of problem, manage risk, guide execution, plan communication and fit a career. Five sections handle these in turn: Problem Selection Rationale; Risk Management, with assumption analysis, go/no-go experiments, checkpoints and mitigation strategies; Execution Strategy, with parameters, a decision tree navigation plan, adversity response protocols and alternative paths (the project ensemble); Communication Plan; and Career Alignment, covering trajectory, skills, network and next steps. In the Bio-Research plugin's scientific-problem-selection skill, this plan is the integration document from Phase 4 of Skill 8, Integration and Synthesis.